**Pre-Release Checklist for a Zoom Rivet Integration**

The Zoom plugin for Claude is a partner-built plugin in the anthropics/knowledge-work-plugins repository. Its Rivet SDK skill compared its guidance with Zoom's Rivet sample code, and its recommendations and warnings are arranged here as checks to run before shipping.

- [ ] **The TypeDoc and changelog have been re-read.** The skill recommends repeating this check ahead of every release.

- [ ] **Code borrowed from samples has been treated as a pattern.** The skill's position is that the sample repositories show patterns to follow and should not be taken as a strict source of truth.

- [ ] **The local compatibility table is current.** The skill suggests keeping one, built as `rivet_version` x `modules_used` x `auth_flows` x `receiver_type`. Each entry ties a Rivet version to the modules, authentication flows and receiver type used with it. A receiver is the server component that `client.start()` bootstraps.

- [ ] **The receiver has been reviewed against the auth flow.** User OAuth behavior varies with the receiver, according to the skill. An app on `AwsLambdaReceiver` needs explicit handling of that receiver's limitations, so the `auth_flows` and `receiver_type` columns of the table deserve to be read together.

- [ ] **Team Chat documentation links have been verified.** The skill noted that certain docs and samples still reference the older `team-chat-apps` paths, whereas current documentation may use updated routing. Any such link copied into project notes should be compared with the current docs.